**Decision guide: does Cortellis Regulatory Intelligence match a team's work?**

Insira's Cortellis Regulatory Intelligence connector, also called the Cortellis Regulatory MCP, appears in the Claude marketplace on claude.com with the tagline "Trusted Regulatory Answers, by Insira". The four checks below compare a team's work with what the listing states.

1. **Check the audience.** The connector is designed for life sciences and regulatory teams. A team in either group belongs to the audience that the listing names.

2. **Check the tasks.** Three activities are available directly within Claude: accessing subscribed and licensed content, navigating complex guidances, and tracking regulatory changes. The first activity is worded in terms of content that is subscribed and licensed.

3. **Check the way of asking.** Questions are put in natural language, which means ordinary written phrasing. The listing says that the resulting answers are accurate, carry references, and are supported by authoritative regulatory sources.

4. **Check the expected benefit.** The listing describes the connector's insights as fast, transparent and compliant. It says that these insights help users accelerate research, reduce manual effort and make better-informed decisions. These statements about quality and benefit are the listing's claims about the Insira connector.

A life sciences or regulatory team that wants to follow regulatory changes or work through complex guidances from inside Claude fits both the audience and the tasks that the Cortellis Regulatory Intelligence listing describes.